Imagine the Hiring plans project in claude.ai carries `people` under `team` for a month, then gets relabeled `legal`. That first month's usage counts toward `people`, and usage after the relabeling counts toward `legal`. The deciding factor is the value held at the moment each bit of usage happened. This time-based attribution is how reports treat project tags, the beta labels for classifying Claude Enterprise usage and cost.